While drawing an architecture diagram for a ransomware-tabletop simulator, a solutions architect routes every Anthropic call through one box: a Microsoft Foundry deployment hosted on Anthropic. One arrow represents fetching the URL that a customer opens to connect their own Anthropic organization.

That arrow needs a different target. The URL is a Verification Portal enrollment link, created for a customer's user profile (the ID sent on that customer's requests) with `POST /v1/user_profiles/{id}/action_urls`. Microsoft Foundry does not offer this endpoint.

For a Foundry deployment hosted on Anthropic, the link is created from the Claude API organization that created the user profile. The diagram should therefore show a second box for that organization. The enrollment call goes there, with the profile's ID in the path and `action.type` set to `enroll_end_user` in the body, and the returned `url` goes to the customer.